**Q: We like to look back at what finished jobs really cost us. Does the work order tab in the claude-for-manufacturing plugin's consolidated dataset carry any of that, or only schedule information?**

From contract version 6 it carries both. The `production_work_orders` tab has the basics: part, qty ordered, due date and status. Version 5 added the sales order the job is built for, as the pair `sales_order` / `sales_order_verbatim`, null where the originating system holds no link. Version 6 added closed-job cost where the ERP holds it: `actual_material_cost`, `actual_labor_cost`, `actual_burden_cost` and `actual_subcontract_cost`, each with `currency`, plus `qty_completed`, `closed_date` and `revision`. All of the version 6 fields are nullable, so a work order row can be present with no cost figures.